Imagine a Claude Opus 4.5 application that closes its message list with an assistant turn holding an opening brace, to nudge the reply toward JSON. Pointed at Claude Opus 5.6, that request fails with a 400 error, and a Claude Opus 4.1 application built the same way fails too. The developer removes the final assistant turn and uses structured outputs or system prompt instructions in its place. The pattern being removed is called prefill.